**Dividing extraction and synthesis between two Claude models**

A question that spans several financial reports can be answered in two stages, with one model reading the documents and another combining what was found. For Apple's 2023 earnings release PDFs, one worked example gives the extraction stage to Claude Haiku 5.5 sub-agents. The final answer, along with a graph built in matplotlib, comes from Claude Opus 5.5. This orchestrator and sub-agent pattern appears in Alex Albert's Claude Cookbook recipe of March 13, 2024, which is titled "Using Haiku as a sub-agent."